A platform engineer named Tobias wrote a logger that he expected to capture every blocked action in Claude Code. To test it, he clicked deny on a permission dialog, and the log file stayed empty.

His logger is attached to the `PermissionDenied` hook event, which covers only denials from the auto mode classifier. Claude Code skips that hook in three other cases: when a person denies a permission dialog, when a `PreToolUse` hook blocks the call, and when a `deny` rule matches. The empty file was therefore the expected result of his test, and only a denial in auto mode would produce an entry.

To limit the logger to one tool, Tobias sets a matcher. `PermissionDenied` matches on tool name and accepts the same values as `PreToolUse`:

```json
{
  "hooks": {
    "PermissionDenied": [
      {
        "matcher": "Bash",
        "hooks": [
          { "type": "command", "command": "/path/to/log-denial.sh" }
        ]
      }
    ]
  }
}
```